**Q: Windows user here. Everything about Claude Code mentions `~/.claude`, and I have no idea what folder that is on my PC.**

On Windows, `~/.claude` means `%USERPROFILE%\.claude`. The notation stands for the `.claude` folder in your home directory, so the Claude Code user settings file `~/.claude/settings.json` is:

```
%USERPROFILE%\.claude\settings.json
```

That file holds personal preferences that apply to you in every project on the machine. It may not exist yet, because installing Claude Code creates no settings file. Don't confuse this folder with a bare `.claude`, which is the folder inside a project. If you have set `CLAUDE_CONFIG_DIR`, Claude Code stores your settings, session history and plugins in that location instead.